Adaptive thinking comes enabled on Claude Haiku 5.5 (`claude-haiku-5-5`) without the developer having to turn it on. In this mode, Claude Haiku 5.5 makes two judgments of its own: whether a request calls for thinking at all, and how much thinking to do. It differs from extended thinking, the manual `budget_tokens` mode found on earlier Claude models. A developer can still influence the depth through the `effort` parameter.